**Q: Can I fire the tools in Anthropic's computer-use-best-practices quickstart myself, with no model involved? I'd like to test them in isolation.**

Use the tool panel, a single page in this claude-quickstarts project for exercising tools by hand without the model in the loop:

```bash
python -m uvicorn dev_ui.tool_panel.server:app --reload
# open http://127.0.0.1:8000
```

Every tool has a form generated automatically from its `input_schema`, the schema describing its inputs. Fill in the fields, set a countdown delay and hit Run. The delay gives you time to switch focus to the target window before the action fires. Afterwards the result pane shows the JSON the tool returned, with any screenshot displayed inline.